**Comparing learn, memory and insights in Verity by Codacy**

According to the Claude marketplace listing for Verity by Codacy, what the plugin catches feeds a knowledge base that the next session builds on. Three of its components deal with material that builds up in a project, and each approaches it differently.

| Component | What it works with | What it does |
|---|---|---|
| learn | Durable project knowledge extracted from past analysis runs | Views and manages it |
| memory | The project knowledge graph at `.verity/memory/` | Browses, queries and extends it |
| insights | Accumulated run data and the Standard's evolution suggestions | Reports quality metrics and manages the suggestions |

The learn and memory components overlap in subject matter. Both cover decisions, patterns and gotchas. Learn's list also includes conventions, while memory's includes security constraints. Their descriptions differ in form as well: learn deals with the knowledge Verity has accumulated from earlier analysis runs, and memory deals with a graph made of typed nodes and edges, which it can extend as well as read.

Insights answers a different kind of question. It reports project quality metrics, and it handles suggestions for evolving the Standard, which a project chooses at setup by either adopting the team's Standard or writing project rules from a repo profile. It applies when the user asks for quality trends or metrics, or whether the Standard should change.